Remove Workspace From Service Account, the Claude API call that removes a service account from a workspace, needs an OAuth access token with the `org:admin` scope. Such a token can come from either of two places. The first is this login command:

```bash
ant auth login --scope org:admin
```

The second is a workload identity federation (WIF) rule. A token from either route satisfies the endpoint, while an Admin API key does not.